**Worked example: a trademark-only user in Parts 2 to 4 of the ip-legal interview**

Suppose an in-house lawyer who handles only trademarks runs the cold-start-interview skill of the ip-legal plugin (anthropics/claude-for-legal). The skill's instructions to Claude would shape the session as follows.

**Part 2, "Jurisdiction footprint" (1-2 minutes).** This part normally asks three subquestions in one batch: where marks are registered, where patents are granted and where the user enforces. For someone practicing a single area, the skill says to ask only the relevant subquestion, so this lawyer is not asked about patent grants.

**Part 3, "Practice documents" (1-2 minutes).** Before any enforcement or approval question, the lawyer is invited to paste contents, give file paths or point to Drive links for a portfolio list, brand guidelines, a cease-and-desist template, an enforcement playbook, an OSS (open source) policy and the IP clauses of a standard agreement. She shares a playbook and a template and skips the rest. Claude is told to read both, extract positions such as approval thresholds and enforcement triggers, and list them under `Seed documents reviewed` in `## IP practice profile`. Part 4 and Part 5 questions that the playbook settles are dropped, and ambiguous answers are confirmed.

**Part 4, "Enforcement posture" (2-3 minutes).** If her playbook is unclear on posture, she confirms one of three. Aggressive means early cease-and-desist letters and willingness to file. Conservative means asserting only when filing is probable and the business has signed off. She picks Measured: a soft letter or outreach first, with escalation only if ignored or if commercial impact is real.

She is also asked what escalates a matter automatically, whoever the default approver is. The common triggers offered are a counterparty that is a current customer or partner, a larger or better-resourced counterparty, an assertion involving a patent, and likely press attention.